**Planning memo: what to settle before picking an inference provider**

To: platform leads
Re: adopting self-hosted Claude Managed Agents

*Access comes first.* Our Anthropic account team handles requests for access to self-hosted Claude Managed Agents. Anyone who belongs to a Claude Console organization that already has access signs in to the Claude Console and switches to that organization.

*The decision.* The server sends its model calls to an inference provider, set in `inference.provider`. The values are `anthropic` (the Claude API), `bedrock`, `vertex`, `foundry`, and `gateway`, which means our own model gateway and carries an additional `format` setting. Some features depend on this choice, and an unsupported one can be skipped with no error, so a trial that runs cleanly does not prove support. We check each feature before choosing and again before any later switch. Support can also differ by model and region, so whoever evaluates a provider reads that provider's documentation as well.

*What does not constrain the choice.* Custom tools, MCP tools, and the tools that our workers run are available on all five providers. If we land on a provider that lacks the `web_search` or `web_fetch` tool, a custom tool or an MCP server is how agents get web access.

*What does.* Async tools are available with `anthropic`, `bedrock`, `vertex`, and `foundry`. A `gateway` deployment, or one in AWS GovCloud, must create sessions without `async_tools`, which Java and PHP spell `asyncTools` and C# and Go spell `AsyncTools`. Please report whether your session-creation code sets that field.

*Open item.* Teams that plan to use risk detection should check each candidate provider against the risk detection availability details and bring the result to the selection meeting.